Naming a shell or interpreter in an NVIDIA OpenShell network rule grants the rule's endpoints to every program it launches. The reason is ancestry: OpenShell lets an unlisted process through when some ancestor process appears in the rule. The openshell-policy project in Anthropic's claude-quickstarts repository confirmed this on two versions, 0.0.116 and 0.1.2, and filed it under "Not an issue" in its ISSUES.md. The rule field that behaves this way is `binaries`.